The stop reason is the first thing to read in a Claude Opus 5.6 response that uses structured outputs or strict tool use, and three values decide the next step. At `end_turn`, the JSON output can be used. At `tool_use`, the tool calls can be run. At `schema_enforcement_failed`, which signals that the response didn't match the schema, the code should throw the response away and retry, with a cap on the number of attempts.